About 15 minutes was the time needed, in one case at Zapier, to get a homepage draft ready to show the CMO and CEO. The draft was an HTML mockup reflecting new positioning, detailed enough for judging page structure and copy direction ahead of deeper production work. To make it, Claude opened the live page in Chrome, picked out its core modules, and generated the revised version. Joe Stych, Zapier's Head of Product Marketing, ran this workflow in Claude Cowork and said he could keep doing other things while it ran.